Authorizing a Zoom App user without redirecting them to a browser takes four steps. The app's backend first supplies a `codeChallenge` and a `state`. The frontend passes them to `zoomSdk.authorize({ codeChallenge, state })`, and a listener registered with `zoomSdk.addEventListener('onAuthorized', ...)` receives a `code` and `state` in the event. Those two values then go to the backend, which exchanges the code for a token. This Zoom Apps SDK flow is In-Client OAuth, and the Zoom plugin's zoom-apps-sdk skill calls it the "Best UX for authorization" because no redirect is involved.